**Q: We have server-managed settings for Claude Code, yet a machine picked its local policy file. I thought the top-ranked source always wins under `"first-wins"`?**

Not always. With `managedSourcesBehavior` at its default `"first-wins"`, Claude Code begins with the highest-ranked managed source that delivers a policy key, meaning any key besides `wslInheritsWindowsSettings` and `managedSourcesBehavior`. It can move to a lower-ranked source in two situations:

- Every policy key in the higher source is invalid or set to `{}`.
- The server-managed settings hold only keys that Claude Code doesn't recognize.

Review what your server-managed settings actually contain, and run `/status` on that machine to see the source used and those skipped. If the machine has a provider or `ANTHROPIC_BASE_URL` set, check its fetch outcome too, because remote settings may be skipped.